Pre-commit hooks in the Claude Cookbooks repository are checks that run automatically before each commit. They format code with ruff, a Python linter and formatter, and they validate notebook structure. A contributor installs them during setup with either command below. When a hook fails, the contributor fixes the issues and tries the commit again.

```bash
uv run pre-commit install
# Or: pre-commit install
```